**Q: As I understand it, `ip-legal` tracks renewals with one command, and matter workspaces are only for firms with multiple clients. Have I got that right?**

You have. In the claude-for-legal IP Counsel Plugin, the two commands are:

```
/ip-legal:portfolio
/ip-legal:matter-workspace
```

The `portfolio` command is the registration and renewal tracker. It shows what's due, what's filed and what needs action. The `matter-workspace` command manages matter workspaces, which keep each client or matter separate, and its options are new, list, switch, close and none. Matter workspaces are for multi-client private practice only, such as a law firm IP associate keeping a workspace per client.